**The `scope` field of the local GitHub connector**

`scope` is an optional field in the local GitHub connector entry for Claude Desktop on third-party inference. It lists the OAuth scopes to request at sign-in, separated by spaces. When omitted, the default is `repo read:org read:user`. The field requires `clientId`, and it is ignored when that client ID belongs to a GitHub App.

```json
{
  "name": "GitHub",
  "server": "github",
  "clientId": "OAUTH_APP_CLIENT_ID",
  "scope": "repo read:org"
}
```